What does a wedding-planning chat need to remember per couple once the server holds the conversation between turns? Its developer first stored only the last response id, and had nothing to send when the server lost a chat.

Claude's message threads (beta, header `message-threads-2026-08-12` on the Messages API) are best-effort. Python code that sends the `thread` field itself tracks four values:

```python
history = []        # your own copy of the whole conversation
previous_id = None  # id of the last response
replayed = False    # the last reply came from a replay
threaded = True     # False once this conversation can't use a thread
```

`history` makes a replay possible, meaning a resend of everything in a new create request. `previous_id` fills `previous_message_id` on a continue request. `replayed` catches a `thread_not_found` error arriving straight after a replay. `threaded` turns false in that case, or after `thread_unsupported_request`, and from then on requests omit `thread`.